Anyone joining an on-call channel set up with Anthropic's oncall-kit should be able to see at a glance what is running there. For that purpose Claude maintains a list giving each routine's name, schedule, one-line purpose, whether it is live or in shadow, and when it last changed. The list lives in a channel canvas, with a pinned message as the fallback, under the title "Standing work in this channel". The `oncall-setup` skill calls it the routine registry.